**Worked example: preparing the environment for an automated Claude Code job**

A team runs a scripted job that uses Claude Code in SDK mode to analyze long source files. The job should end by itself, read big files whole, pass a provider-specific parameter, and have Claude wait for its subagents. The wrapper script exports four variables before launch:

```bash
export CLAUDE_CODE_EXIT_AFTER_STOP_DELAY=5000
export CLAUDE_CODE_FILE_READ_MAX_OUTPUT_TOKENS=60000
export CLAUDE_CODE_EXTRA_BODY="$PROVIDER_PARAMS_JSON"
export CLAUDE_CODE_FORK_SUBAGENT=0
```

The numbers are this team's choices, not defaults, and `PROVIDER_PARAMS_JSON` is the team's own shell variable holding a JSON object.

The first line sets an exit timer. `CLAUDE_CODE_EXIT_AFTER_STOP_DELAY` is measured in milliseconds and counts from the moment the query loop becomes idle, so `5000` makes Claude Code exit automatically after five idle seconds.

The second line changes how much a file read can return. By default the limit on file reads is at least 25,000 tokens, and `CLAUDE_CODE_FILE_READ_MAX_OUTPUT_TOKENS` overrides it. The value is not an absolute ceiling: a read that Claude makes with the `allow_large` parameter can exceed the limit when the context window has room.

With the third line, Claude Code merges the JSON object into the top level of model request bodies. `CLAUDE_CODE_EXTRA_BODY` suits provider-specific parameters that Claude Code doesn't expose directly. Some requests outside the conversation, such as `/model` checks, go out without the merge.

The last line disables fork mode. That mode is on by default and allows Claude to start forks on its own; `CLAUDE_CODE_FORK_SUBAGENT=0` turns it off, which lets Claude wait for a subagent.